Yesterday a URL ending in `.p/{width}` worked; today it returns `404`. An engineer at an e-book publisher sees this in the logs of the tool he wrote to read hashes from the Access Transparency record, and he suspects data went missing.

A filled tile can explain it. In the transparency log (beta), `.p/{width}` addresses a partial tile, a block of hashes that is not yet full. Once that tile fills, a request for its earlier partial form can return `404` even though the full tile exists.

Under tlog-tiles, the open specification the log follows, recovering is the client's job. His tool should retry `GET /v1/compliance/transparency_log/tile/{level}/{index}` without the partial suffix to get the full tile. Standard tlog-tiles clients already perform this fallback, so adopting one also removes the problem.